**Two email addresses and a session that won't open**

After a company rebrand, Aiko's Slack profile uses the new email domain while her Claude account still uses the old one. She clicks a session link that Claude posted in a public design channel, and claude.ai returns a not-found page.

Sessions that Claude Tag (Claude in Slack) runs from a channel are shown only to accounts in the Claude organization paired with the workspace, so the first step is to sign in to claude.ai with the account belonging to that organization.

claude.ai also has to match Aiko to her Slack identity. It does that through a connected Slack account or, failing that, through the email address on the Claude account. Her addresses differ, so she has to connect her Slack account first. She sends `@Claude` a direct message in Slack, and it prompts her to connect. Then she can try the link again.